**The `interleaved-thinking-2025-05-14` beta**

`interleaved-thinking-2025-05-14` is the Claude API beta for interleaved thinking, meaning thinking that happens between tool calls. Extended thinking (the `"enabled"` type with `budget_tokens`) needs a beta for this behavior, and only certain models support it there. Adaptive thinking has interleaved thinking built in, with no beta required. A request that migrates to `thinking.type` of `"adaptive"` should have this value deleted from its betas.